Magnific Agent, the Claude-based creative agent from the AI creative platform Magnific, includes controls on what a run can spend. Before any credits are used, it shows the user approval and cost cards. For long runs, which can involve planning steps, generating assets and iterating on them, spending limits and hard-stop guards keep the work inside budget.